**Exit codes of `claude plugin eval`**

`claude plugin eval` (Claude Code v2.1.269 or later) reports how a plugin's eval run ended through its exit code:

- `0`: every case meets the threshold and nothing else failed the run
- `1`: a failing case, a load error, an untrusted plugin directory, a run that ended on an API error, or another failure
- `2`: a partial run
- `130`: interrupted
- `143`: terminated